Can a Haiku model produce a JSON response body that matches a schema? With `claude-haiku-4-5-20251001` or `claude-haiku-5-5` it can. On the Sonnet side, the same holds for `claude-sonnet-4-6`, `claude-sonnet-5`, `claude-sonnet-5-5` and `claude-sonnet-5-6`. The developer sends a JSON schema with the request to the Claude API, and the model's response follows it. These six models do so through structured outputs.